**The `Agent` tool (Claude Code, Python Agent SDK)**

`Agent` is the built-in Claude Code tool that launches a new agent to handle complex, multi-step tasks autonomously. It used to be called `Task`, and that earlier name is still accepted as an alias when the tool is available to the session. In the Python Agent SDK, the `tools` list in the init `SystemMessage` reports the tool under the name `Task` for backward compatibility, even though its current name is `Agent`.